`vaults.get` and `vaults.list` are the vault permissions found in all three predefined IAM roles on Claude Models on Google Cloud (Anthropic managed): Admin (`roles/claude.admin`), User (`roles/claude.user`) and Viewer (`roles/claude.viewer`). The listing route `GET /v1/vaults` uses `vaults.list`. Four permissions that modify vaults are restricted to Admin and User, namely `vaults.create` for `POST /v1/vaults`, `vaults.update`, `vaults.archive`, and `vaults.delete` for `DELETE /v1/vaults/{vault_id}`.